When several people want to write in one document at once, with Claude writing in it alongside them, one of Claude's named artifact kinds is suited to the job. The defining need is simultaneous writing by the person who asked, their teammates and Claude, as opposed to a deck, a spreadsheet or an interactive page such as a tracker. The kind of artifact for that shared document is Claude Docs.